Storing a prompt for an hour on the Claude API costs double the model's base input price, while storing it for five minutes costs 1.25 times that price. Retrieving the stored content later is much cheaper, but no single rate covers every model: it falls between 0.025 and 0.1 times base input, and the retrieval keeps the duration of the write that came before it. These charges are the 1-hour cache write, the 5-minute cache write and the cache read (hit) of prompt caching.